**Keeping a new tunnel out of the default workspace**

Imagine a team whose federation rule is scoped to a separate workspace and who let the setup component create their MCP tunnel, a research preview feature of Claude Platform. With no workspace specified, setup uses the organization's default one, which is not where their rule is scoped. An auto-created tunnel also ends up in the workspace that setup uses. The team therefore supplies the rule's workspace ID, in the form `wrkspc_...`, before running setup with Docker Compose, by setting `ANTHROPIC_WORKSPACE_ID`.

```bash
export ANTHROPIC_WORKSPACE_ID=wrkspc_...
docker compose run --rm setup
```